**Shared traits in prompt examples**

Examples in a Claude prompt pass along whatever they have in common, whether you intended it or not. On Claude Platform, this can help: when a coffee roaster's sample replies to reviews are all short, Claude's replies come out short too. It can also backfire. If each of those sample replies ended with a brewing tip, Claude might offer a tip to a customer who never asked for one.